**The token-limit note appended to the user message**

The token-limit note makes Claude Fable 5.1's thinking much shorter on prose and code requests at `xhigh` or `max` effort. Append it to the end of the user message and replace `[max_tokens]` with the request's real `max_tokens` value, such as 64,000. It begins:

```text
Everything produced in one reply, including any reasoning or drafting done before the reply, counts toward a single limit of about [max_tokens] tokens. If that limit is reached before the reply is finished, the person receives a cut-off response and has to start over.
```

The rest forbids composing the output twice and redirects reasoning toward the request, its inputs and the structure.